**Q: I assumed Claude for PowerPoint only works on whole slides. One of mine has four subsections and I want to shorten just one. Am I stuck doing that manually?**

That assumption is mistaken. Claude for PowerPoint knows which slide and which object you have selected, so you make a targeted edit by selecting the content and giving an instruction. Consider a dense regulatory slide covering open banking, real-time payments, digital assets, and compliance. Select only the compliance and data governance section and say: "Simplify this section. It currently lists DORA, GDPR, the RegTech market figure, and regulatory sandboxes. Condense it into one line that captures the key point." Claude rewrites that section as a single line, and the other three sections stay untouched.